A URL is how a remote MCP server gets added to an agent that is being configured visually. After the address is entered, there is also an authentication step, whose purpose is to let the agent take action on the developer's behalf. Both happen in the Claude Console agent builder, under the field called MCP servers, as part of defining an agent for Claude Managed Agents, which is in beta on the Claude API and Claude Platform on AWS.